**Q: Besides the notebooks, do the Claude Managed Agents docs pages have their own worked examples? What do they build?**

They do, according to the launch-your-agent example bank collected on 2026-06-14. A financial analyst building a DCF model in .xlsx is the running example on two pages. On the Outcomes page it serves as a spreadsheet deliverable graded against a rubric, and on the Skills page it illustrates the `xlsx` skill. The quickstart uses a different agent: its default is a coding assistant that writes code, runs it, and verifies the output file.